An outdated price list was uploaded to Claude, and Camille, who runs sales enablement tooling, wants to know which conversations used it so the reps can recheck their quotes. The upload record she pulled shows no conversation.

That null is expected. In the Claude Compliance API feed (`GET /v1/compliance/activities`), the `claude_file_uploaded` activity fills `claude_chat_id` only if the chat was known at upload time. In the upload-then-attach flow, where the file is uploaded first and attached to a chat afterwards, the field is null.

To find which chats the file was later attached to, Camille takes `claude_file_id` from the upload activity and calls a different Compliance API endpoint:

```
GET /v1/compliance/apps/chats/files/{claude_file_id}
```

A null `claude_chat_id` therefore says nothing about whether the file ended up in a chat.